Two companies in the same peer group may deserve different multiples. The one that grows faster or earns higher margins warrants a higher multiple, a bigger company typically commands a premium owing to its liquidity, and a market leader is also priced at a premium. Exposure to developed versus emerging markets matters too. Weighing these factors is called premium/discount analysis in `valuation-methodologies.md`, where Anthropic's initiating-coverage skill, in the anthropics/financial-services GitHub repository, makes it part of trading comparables, the valuation of a company against similar public ones.